A brewery's fermentation monitor has Claude plan a check, read a tank sensor, and respond. When a reading is far from target, the brewer wants Claude to stop and reconsider, yet all reasoning comes before the first sensor call. The app uses extended thinking on the Claude API.

The thinking type determines where reasoning can appear in a tool loop. Extended thinking, which is deprecated, always comes before the first call, but it appears after a tool result only with a beta.

Adaptive thinking suits the brewer's goal. It can appear before the first call when the request calls for it, and after a tool result when the result calls for it. Thinking after a result applies on every model that has adaptive thinking. Neither position is guaranteed, so the monitor should handle responses that lack a `thinking` block.